A front-end developer notices that her shopping chat freezes right after the assistant tries to show a row of suggested follow-ups. Her app drew them and sent nothing back.

With the shopping agent from Anthropic's commerce-agents repository on Managed Agents (beta), an `agent.custom_tool_use` event is a presentation tool call, and every such call needs a reply or the session waits. That includes `present_suggestions`, which is what stalled her chat.

The host app handles each call in order. It validates the payload against `shopping_agent/tools/presentation.py`. It fills in titles, prices and order data by id from its own systems, with `shopping_agent/enrichment.py` as the reference join. It renders the result. Then it replies with a `user.custom_tool_result`. For suggestions, the text of the agent's reply arrives as the `agent.message` after the chips' result.